Two developers at a travel booking company disagree about how to build their customer assistant. One wants direct control of each model call, the other wants a ready-made agent toolkit, and both fear that the choice will lock them into a single cloud. For Claude Commerce Agents, Anthropic's commerce-agents repository, those two options carry the same reach. The Messages API runtimes and the Agent SDK runtimes are each supported on all five platforms in the repository's support matrix: the Anthropic API, GCP Vertex AI, AWS Bedrock, Microsoft Foundry, and an in-house gateway. The developers can therefore choose between these two runtime paths without regard to their cloud. The repository's third path, Managed Agents, has narrower support, so the same freedom does not extend to it.